**I only start the next outcome after `satisfied`. My pipeline hangs whenever a stage doesn't pass. Am I being too strict?**

Stricter than the platform is. In Claude Managed Agents (beta), the grader reports each verdict in the `result` field of `span.outcome_evaluation_end`, and four values are terminal. A new `user.define_outcome` may follow any of them:

- `satisfied`: the rubric was met.
- `max_iterations_reached`: no more grader cycles, though the agent may run one final revision before the session goes `idle`.
- `failed`: the rubric fundamentally doesn't match the task.
- `interrupted`: a `user.interrupt` arrived while the outcome was active.

Waiting for `satisfied` alone misses the other three endings. The remaining value, `needs_revision`, is not terminal: the agent is starting another iteration, so hold the next outcome back.